`admin.denied` is the Claude apps gateway audit event for a rejected admin-API authentication attempt. It records the client IP, method, path, and reason, and it excludes the presented key material. The reason is one of:

* `invalid_key`: the `x-api-key` header matched no configured key.
* `bearer_rejected`: the request had only an `Authorization` header, and it didn't verify as a gateway session in `admin.admin_groups`.
* `no_credentials`: both headers were missing.